**Q: Claude popped up "Finish webhook setup in GitLab" with a URL and a token while I was adding our plugin marketplace. Can I close it and come back later?**

Finish first, because the token is displayed only once. The message appears when your GitLab access token can't manage webhooks, so Claude can't create the automatic-sync webhook for the organization marketplace itself (GitLab sync is in beta on Team and Enterprise plans). In the GitLab project, open Settings > Webhooks and add a webhook using that URL. A Secret token goes in GitLab's Secret token field. For a Signing token, used on gitlab.com and self-managed versions 19.1 or later, select "Generate signing token" and overwrite the generated value with Claude's. Enable Push events and save. Optionally, run Test > Push events and check for HTTP 200.